**How fast can I bulk-download plugin archives? Does the download call have its own quota?**

Download Plugin Version Archive, in Anthropic's Plugins API for Claude Enterprise organizations, is limited to 300 requests per minute, and that allowance is not reserved for downloads. All Plugins API `GET` requests and validation requests draw on the same 300. The limit is counted for the organization in which the key was created; if the key has no organization of its own, it is counted for the parent organization. A bulk download job therefore has less room whenever other Plugins API reads or validations for that organization run in the same minute.